**Where to find the simplest Claude Code plugin example**

A developer who wants to see the smallest working shape of a Claude Code plugin, with one command and nothing more, can look at a sample plugin called `hello-world`. That sample is one of three example plugins included with a skill that teaches plugin architecture and directory layout. The skill is plugin-structure, part of the plugin-dev plugin in the anthropics/claude-plugins-official repository, and the file holding the bare-bones sample is `minimal-plugin.md`.